Encrypting a Workspace's stored data with a customer-managed encryption key (CMEK) on the Claude API requires an organization with CMEK enabled and a key configuration created through the External Keys API. The attachment is permanent, because a key on a Workspace can be neither removed nor swapped for another. The configuration's ID is passed as `external_key_id` in a call to Update Workspace, `POST /v1/organizations/workspaces/{workspace_id}`.